**Which charter sections can an MCP interest group skip?**

Working groups and interest groups in the Model Context Protocol (MCP) community write their charters from the same template, but they are not obliged to complete exactly the same parts. Certain sections are mandatory when the charter is for a working group and are left to the author's choice when it is for an interest group. The template identifies these sections with the marking **(WG only)**.